**Q: On Claude Platform on AWS, can I change the effort level during a conversation? Hoping to do it with a Mythos model.**

You can change it, but the Mythos models aren't on that platform's supported list. Per-message effort, where a `role: "system"` message with `output_config.effort` sets the level for later turns, is in beta for the Messages API on Claude Platform on AWS with eight models: Claude Fable 5.2, Claude Fable 5.1, Claude Opus 5.6, Claude Opus 5.5, Claude Opus 5, Claude Sonnet 5.6, Claude Sonnet 5.5 and Claude Haiku 5.5. That is the Claude API's set of ten minus Claude Mythos 5.2 and Claude Mythos 5.1. The Claude API supports the feature on both Mythos models. Send the `mid-conversation-output-config-2026-07-01` beta header to enable it.